Before Step 5 of the Claude Code Migration Kit (hello world, then smoke) begins, the human gets a forecast of how long it will take, in two measures: wall-clock minutes and active-attention minutes. Claude bases the forecast on the build rounds it has just timed in Step 4 and places it at the end of its report. It also stops to display how the error counts changed from round to round. Both requirements come from Anthropic's survey build prompt, `prompts/05-survey-build.md`.